**Can I reconstruct Claude's full input from a remote session transcript?**

*I've worked with conversation logs for years and planned to treat the Compliance API transcript of a cloud Cowork session as the exact message history.*

Don't rely on it for that. A remote session transcript (covering sessions in the cloud, such as Cowork cloud sessions) doesn't contain every message that Claude received, so the history you rebuild may be missing inputs. The role label is also weaker evidence than it looks: some messages marked `user` didn't come from a person. Avoid presenting the transcript as complete input, and avoid attributing each `user` message to the session's owner.